**The reconciliation pass for local session transcripts**

A reconciliation pass is a periodic revisit of an older time window of Compliance API local sessions, which are Claude Enterprise sessions run on users' machines. It is a more thorough alternative to widening the overlap between consecutive `updated_at.gte` polls of the session list. The approach works because retrieving a session through `GET /v1/compliance/apps/sessions/local/{session_id}`, or its transcript through the `/messages` path under it, always reflects the exact latest retained call. Messages fetched again are deduplicated on `id`.